Roughly 5 minutes is how long a GitHub-issued OIDC identity token lasts after it is issued. For a GitHub Actions workflow that exchanges such tokens for Claude API access tokens through Workload Identity Federation, that limit applies to the individual token only. A replacement can be fetched whenever needed, early or late in the job, because the token-request endpoint, `ACTIONS_ID_TOKEN_REQUEST_URL`, keeps working until the job ends.